**Q: Same playbook, same pushback on every SaaS deal regardless of size, right?**

No. The saas-msa-review skill, which handles subscription agreements in the commercial-legal plugin of Anthropic's claude-for-legal repository, tells Claude to calibrate how hard to negotiate based on two things: contract value and switching cost. Its own example contrasts two deals. A $5K/year tool with easy alternatives gets a lighter touch than a $500K/year platform that the company will build on top of. The first is low in value and simple to replace, and the second is a large contract that the business will depend on.